Hybrid search with contextual BM25, which combines embedding search and keyword search, is the option that the Claude Cookbook guide "Enhancing RAG with contextual retrieval" (September 13, 2024) suggests for a balanced production RAG system. It offers strong performance, 93% Pass@10 (the correct chunk among the top 10 results), without per-query costs. The trade-off is operational: it requires Elasticsearch infrastructure and the maintenance that comes with it.